`SystemPromptFile`, which loads a prompt from disk, is the form to use for large system prompts in the Python Agent SDK. The SDK places a string `system_prompt` on the Claude Code CLI subprocess's argv, so OS command-line length limits apply before any API request is sent. On Linux, a single argument longer than roughly 128 KB fails at process spawn with `Argument list too long`. Windows caps the whole command line at roughly 32 KB, so strings fail sooner there.

```python
from claude_agent_sdk import ClaudeAgentOptions

options = ClaudeAgentOptions(
    system_prompt={"type": "file", "path": "long_prompt.txt"},
)
```